# Code review: the wrong string passed to nested plugin calls

A pull request against an admin tool written with the Anthropic Go SDK contained these calls to the beta plugin sub-resources:

```go
p := client.Beta.Organization.Plugins
ver, err := p.Versions.Get(ctx, pluginID, getParams)
resp, err := p.Versions.Download(ctx, pluginID, downloadParams)
setting, err := p.InstallationSettings.Update(ctx, pluginID, updateParams)
settings, err := p.InstallationSettings.List(ctx, pluginID, listParams)
```

**First call.** `Versions.Get` maps to GET /v1/organizations/plugins/{plugin_id}/versions/{version}, and its string argument is the version. The call compiles because both values are strings, but the plugin ID is the wrong one to pass. The parameters are `anthropic.BetaOrganizationPluginVersionGetParams`, and the result is `*anthropic.BetaPluginVersion`.

**Second call.** The same fix applies to `Versions.Download`, which takes the version and `anthropic.BetaOrganizationPluginVersionDownloadParams`. It hits the version path with `/content` appended and returns a plain `*http.Response`, not a typed struct.

**Third call.** `InstallationSettings.Update` wants the target, meaning the final segment of POST /v1/organizations/plugins/{plugin_id}/installation_settings/{target}. It takes `anthropic.BetaOrganizationPluginInstallationSettingUpdateParams` and returns `*anthropic.BetaPluginInstallationSetting`. Its counterpart `Remove` follows the same rule: it takes the target with `anthropic.BetaOrganizationPluginInstallationSettingRemoveParams`, sends DELETE to that path and returns `*anthropic.BetaDeletedPluginInstallationSetting`.

**Fourth call.** This line is correct. `InstallationSettings.List` does take the plugin ID, along with `anthropic.BetaOrganizationPluginInstallationSettingListParams`. It calls GET /v1/organizations/plugins/{plugin_id}/installation_settings and returns `*pagination.PageCursor[anthropic.BetaPluginInstallationSetting]`.

Requested change:

```go
ver, err := p.Versions.Get(ctx, version, getParams)
resp, err := p.Versions.Download(ctx, version, downloadParams)
setting, err := p.InstallationSettings.Update(ctx, target, updateParams)
settings, err := p.InstallationSettings.List(ctx, pluginID, listParams)
```